Seating charts, vendor emails and day-of timelines all come from one strong Claude model in a wedding-planning app. A lower-priced model is available, and the developer has two ideas for it. It could write the vendor emails outright, or it could prepare notes that the strong model reads before writing them.

Only the first idea fits how cheap tokens save money. The rule in an eval-driven cost-reduction search is substitution versus addition. Cheap tokens pay by substitution, when the cheap model does the work instead of the strong one. They never pay by addition, when a helper sits alongside a strong lead, since the lead spends roughly an order of magnitude in its own tokens to consume the help.

So the developer tests the cheap model alone on vendor emails against the app's eval and drops the note-taking helper. The pattern comes from representative benchmark evals and should be re-measured.